# Code review: a script that removes a service account from a workspace

A teammate submitted this call to the Claude API's Remove Workspace From Service Account endpoint, with a note saying that `ANTHROPIC_API_KEY` holds the organization's Admin API key.

```bash
curl https://api.anthropic.com/v1/organizations/service_accounts/$SERVICE_ACCOUNT_ID/workspaces/$WORKSPACE_ID \
    -X DELETE \
    -H 'anthropic-version: 2026-10-21' \
    -H "Authorization: Bearer $ANTHROPIC_API_KEY"
```

**Blocking: the credential.** The command is written correctly, but the value behind the variable is the wrong kind. This endpoint accepts no Admin API keys. The bearer value must be an OAuth access token with the `org:admin` scope. Obtain one by running `ant auth login --scope org:admin`, or through a workload identity federation (WIF) rule, and update the note so that the next reader is not misled by the variable's name.

**Approved: the path.** The endpoint takes two path parameters, both strings, and the script has them in the right order. `$SERVICE_ACCOUNT_ID` fills `service_account_id`, the ID of the service account, and `$WORKSPACE_ID` fills `workspace_id`, the ID of the workspace.

**Approved: the version header.** `anthropic-version` is an optional string header on this endpoint, and sending `2026-10-21` as shown is valid.

**Suggestion: reruns.** If the script is run twice, the second run also gets 200, since removal is idempotent and an already removed membership is not an error. No guard against double execution is needed for this call.